# Comparing tool lists in two Claude Code Base Action examples

The Claude Code Base Action runs Claude Code in GitHub Actions, and the `--allowedTools` flag in its `claude_args` input lists the tools that Claude is allowed to use. Two examples in the action's README fill that list differently.

| | PR code review | MCP with custom tools |
| --- | --- | --- |
| Bash | Two specific `git diff` commands | `Bash(git:*)`, all git commands |
| Other built-in tools | `Read`, `Glob`, `Grep`, `Write` | `Read` |
| MCP tools | None | `mcp__server-name__custom_tool` |

**The review example.** This workflow fires on `pull_request` events of types `opened` and `synchronize`, runs on `ubuntu-latest`, and checks out with `actions/checkout@v6` at `fetch-depth: 0`. Claude is asked for a markdown review covering code quality, potential bugs and performance issues. Its shell access is spelled out command by command:

```
--allowedTools "Bash(git diff --name-only HEAD~1),Bash(git diff HEAD~1),Read,Glob,Grep,Write"
```

**The MCP example.** Here the list is combined with `--mcp-config`, which loads an MCP server that supplies further tools:

```yaml
claude_args: |
  --mcp-config "mcp-config.json"
  --allowedTools "Bash(git:*),Read,mcp__server-name__custom_tool"
```

The last entry follows the pattern `mcp__<server-name>__<tool>`. Its middle part matches a key in the config file, which is a JSON object with `mcpServers` at the top level. Each server name under that key maps to a `command`, its `args`, and an `env` object for variables such as an API key:

```json
{"mcpServers":{"server-name":{"command":"node","args":["./server.js"],"env":{"API_KEY":"your-api-key"}}}}
```